**Writing a team wiki page on making Claude responses predictable. Which prompt-level techniques belong on the list, and do any come with a catch?**

Four belong there. You can define the exact output format you want, prefill the response (write the opening of the `Assistant` turn yourself), constrain Claude with examples of the desired output, and ground its answers in retrieval.

The catch applies to prefilling. Claude 4.6 and later models don't support it, and neither does Claude Mythos Preview. On those models, substitute system prompt instructions, or structured outputs where the model supports that feature.

Add one more note to the wiki: when the goal is JSON that follows a schema, use structured outputs rather than prompting, unless the job needs more flexibility than a schema allows.